A client that does not yet know a remote server's address cannot call a runtime mechanism like the Model Context Protocol's `server/discover` RPC, since such calls work only once the connection target is known. Discovery that precedes picking or opening a transport therefore has to happen out of band. SEP-2127 (created 2026-01-21) gave this gap as the motivation for a static metadata format named MCP Server Cards.